A request from Claude Code to an HTTP or SSE MCP server can fail because the reply was too large, even when the compressed payload looked small: the size that counts is the decompressed one, taken per JSON body or per stream event. Claude Code quits reading at the cutoff. Server maintainers avoid this by returning smaller responses, and pagination is one way to do so. The cutoff is 16 MiB.